**Skipping the preamble before JSON on Claude Haiku 4.5**

To stop the legacy Claude Haiku 4.5 from writing introductory text ahead of its JSON, supply the beginning of its reply yourself, up to an opening brace, as the last entry in the messages list:

```python
{"role": "assistant", "content": "Here is the JSON requested:\n{"}
```

The technique is called prefill and is shown in Python in the Claude Cookbook's March 3, 2024 "JSON mode" recipe. It also removes Claude's chance to do chain-of-thought reasoning before the JSON. Claude Opus 5.5, Claude Sonnet 5.5, Claude Fable 5.1, and Claude Haiku 5.5 answer such a request with a 400.